**Is there a way to get ready-made math questions into Claude? I teach math and saw something called Eedi mentioned.**

Yes. Eedi appears as a plugin in the Claude marketplace on claude.com, and its listing page has an "Add to Claude" button for connecting it. The listing sums up the plugin's purpose in one line: "Access Eedi's high quality math questions." That description of quality is the listing's own wording. Once added, the Eedi plugin is meant to give Claude access to Eedi's math questions, which the listing calls Diagnostic Questions.